When an agent on the Claude API has its tools added or removed partway through a session, the prompt cache is invalidated. An agent whose tool needs change as it works requires a method that leaves the cached prefix, the earlier part of the prompt, untouched. Appending tool definitions achieves this where replacing them does not, and appending is how tool search loads schemas. That makes tool search the workaround for dynamic tool discovery in cached agents.